**IP allow list inheritance for installed GitHub Apps**

IP allow list inheritance for installed GitHub Apps is a setting in the GitHub enterprise settings. Enabling it fixes the case where a GitHub Enterprise Cloud organization restricts access by IP address and the Claude GitHub App, used by Code Review for Claude Code (Team and Enterprise plans), can't access repositories. The Claude GitHub App registers its IP ranges, so the setting allows access without manual configuration.